Editing a sandbox values file is only half of re-enabling idle cleanup on a Kubernetes deployment of self-hosted Claude Managed Agents. Each environment needs its own deployment of the sandbox chart, taken from the running release's archive, before the new retention value applies. Save any `/workspace` files you need ahead of this, as sessions over the limit can lose them in minutes. For an environment whose Helm release and namespace are both `cma`, this applies the changed `dispatcher.retentionDays`:

```bash
helm upgrade cma kubernetes/chart --namespace cma -f cma-values.yaml --wait
```